**Turning off cloud sessions or stripping credentials behind a gateway**

Suppose an administrator running Claude Code behind an LLM gateway wants to switch off cloud sessions, or to keep Anthropic credentials out of the child processes that Claude Code launches. Neither goal has a dedicated entry in the managed settings file. Cloud sessions can't be disabled by any managed key. Removing Anthropic credentials from child processes is something the HIPAA configuration does, and there is no settings key limited to that one effect. Gateway sessions can't use the HIPAA configuration, so managed settings keys reproduce only part of it.